**My dispatcher replies "running" to every slow tool call. We just enabled programmatic tool calling on the Claude Messages API. What needs to change?**

The dispatcher has to look at who made the call. When the `caller` field of a `tool_use` block names code execution, the call came from Claude's code, and such a call can't be async. Finish the work and answer with a final result instead of a running result (the kind that says a call is still in progress).

Other async calls aren't blocked by this. If an earlier async call has output ready, its late result can go in the same `user` message as that final result. Leave user text out of the message while the run of Claude's code is unfinished.